**My system prompt for Claude is a product manual held in one PHP variable. What do I wrap it in so that it gets cached, and can I set the lifetime?**

Wrap it in a text block. With the Anthropic PHP SDK, prompt caching of a system prompt works by giving `system:` an array of text blocks and setting `cacheControl` on the last one. Array-shape syntax with camelCase keys is the idiomatic style:

```php
$message = $client->messages->create(
    model: 'claude-opus-5-6',
    maxTokens: 16000,
    system: [
        ['type' => 'text', 'text' => $manual, 'cacheControl' => ['type' => 'ephemeral']],
    ],
    messages: [['role' => 'user', 'content' => 'Summarize the key points']],
);
```

For a 1-hour TTL (time to live), keep the type as `ephemeral` and add a `ttl` key: `'cacheControl' => ['type' => 'ephemeral', 'ttl' => '1h']`.